**Q: Risk types in the Operations plugin's risk-assessment skill: how many, and which?**

Six. The risk-assessment skill, part of the Operations plugin in Anthropic's anthropics/knowledge-work-plugins repository, sorts risks into these categories: Operational, Financial, Compliance, Strategic, Reputational and Security. The skill illustrates each one with three examples. A system outage is listed as Operational, a budget overrun as Financial, an audit finding as Compliance, a competitive threat as Strategic, public perception as Reputational and a data breach as Security. The categories describe what kind of risk something is, while its severity comes from the skill's separate matrix of likelihood and impact.